**Code review: a Python parser for transparency log checkpoints**

This Python function parses a checkpoint (the signed statement of tree size and root hash) from the Access Transparency transparency log, a beta feature of the Compliance API. `held_keys` is a locally stored map from `key_hash` to key entry.

```python
import base64

def parse(note: bytes, held_keys: dict):
    body, sigs = note.split(b"\n\n", 1)
    origin, size, root = body.split(b"\n")
    for line in sigs.splitlines():
        raw = base64.b64decode(line.split(b" ")[-1])
        yield held_keys[raw[:4].hex()], body, raw[4:]
```

**Correct:** Splitting the decoded value at byte 4 is right. The leading 4 bytes are the `key_hash` that selects a key, and the remainder is the signature.

**The body loses a byte.** The split drops the body's trailing newline, which is signed along with every other byte before the blank line. Verify over `body + b"\n"`.

**Three-way unpacking is too strict.** Extra lines can follow the root hash. Ignore those the code does not understand, but leave them in the signed bytes, since the signature covers them.

**An unknown key raises `KeyError`.** A signature line is ignored when its key hash is not held or its name differs from your origin. Because this verifier stores keys locally, an unfamiliar `key_hash` should also trigger a fresh read of `GET /v1/compliance/transparency_log/keys`.

**`origin` is never compared.** A valid signature from a key in Anthropic's published key fingerprints shows that Anthropic's transparency log service issued the checkpoint. The tie to your organization comes from the signed origin line, so compare it with `axt.anthropic.com/<organization UUID>` derived on your side. The `key_hash` cannot do that job: it is the first 4 bytes of the key's SHA-256 `fingerprint`, a selector rather than an identity, and it stays the same across origins.